Which tool gives way when a developer's own tool is named `wait` and the Claude Messages API request also needs async tools? The developer's custom tool does. Rename it, for example to `pause_job`, and update its past calls in `messages`. The other claimant, the wait tool for async tools, is always called `wait`. Leaving both in `tools` under that name returns a 400 `invalid_request_error` that reads `Tool names must be unique`.